A data scientist at a publishing house has been judging her extracted people and places by skimming the output. She wants numbers, but worries that trivial naming differences will be counted as errors.

The Claude Cookbook knowledge graph guide measures graph quality with precision and recall against a gold set, a collection of hand-labeled correct answers. Precision is the share of predicted items that are in the gold set, and recall is the share of gold items that were found. The guide ships two files. `data/sample_triples.json` is a small hand-labeled set covering two of its articles. `data/alias_map.json` normalizes surface-form variants to gold names, so "the Moon" and "Moon" count as the same hit. In Python, with the alias map loaded as `ALIASES`:

```python
def norm(name: str) -> str:
    lower = name.lower().strip()
    return ALIASES.get(lower, lower)
```

Both predicted and gold names pass through `norm` before comparison.